**Letting developers run tool servers on their own machines**

Oliver, a backend developer, wrote a small program that exposes his local database to Claude as an MCP server launched by a command. He wants to know whether his company's Claude Desktop on 3P (third-party) will run it.

The deciding key is `isLocalDevMcpEnabled`, shown as "Allow local MCP servers". It is a boolean, defaults to `true`, and has existed since version 1.2581.0. While on, it lets users run local (stdio) MCP servers that they add in Developer settings, so Oliver can add his there unless the administrator has disabled it.

An administrator considering `false` should know two things. Turning the key off also stops most plugins' local MCP servers. And Claude Code managed settings usually win over this key without `parentSettingsBehavior: merge`.